**A Sample Brand Reference Inside a Custom Skill**

Skills are organized packages of instructions, executable code and resources that give Claude specialized capabilities for specific tasks. Anthropic's claude-cookbooks repository on GitHub contains a custom skill called applying-brand-guidelines, kept at `skills/custom_skills/applying-brand-guidelines`. One of its files, REFERENCE.md, is a sample brand guidelines reference written for Acme Corporation, a made-up company. Its topics are a quick reference card, color codes, document templates, accessibility standards, file naming, common mistakes, department-specific rules, international formats, version history and contacts.

The quick reference card holds two lists of five. A document must have the company logo on its first page or slide, the correct brand colors with no variations, approved fonts only, consistent formatting throughout and a professional tone of voice. It must never contain competitor logos or references, unapproved colors or gradients, decorative or script fonts, pixelated or stretched logos, or informal language or slang.

"Correct brand colors" is made concrete by two tables. The digital table gives each color a hex code, RGB values and an intended usage, while the print table gives CMYK values and a Pantone match. Acme Blue, for instance, is #0066CC (RGB 0, 102, 204) on screen, where it serves primary headers and CTAs, and CMYK 100, 50, 0, 20 or Pantone 2935 C on paper.

Three placeholder templates fix recurring text, with brackets marking what the author fills in. The email signature is:

```
[Name]
[Title]
Acme Corporation | Innovation Through Excellence
[Phone] | [Email]
www.acmecorp.example
```

A slide footer carries the copyright, the word "Confidential" and a page number. A report header carries the logo, the document title and "Page [X] of [Y]".